**Which calls do I use to get into and out of a meeting with the Zoom Meeting SDK on Linux?**

The Linux reference in the partner-built Zoom plugin (GitHub repository anthropics/knowledge-work-plugins) lists them on the `IMeetingService` interface. `SetEvent(IMeetingServiceEvent*)` sets the meeting callback, `Join(JoinParam&)` joins a meeting, `Start(StartParam&)` starts one, and `Leave(LeaveMeetingCmd)` leaves it. All four return `SDKError`, the SDK's error code type.

Two further methods report on the meeting and have different return types. `GetMeetingStatus()` gives back a `MeetingStatus` value, and `GetMeetingInfo()` gives back an `IMeetingInfo*`. The reference cautions that methods and types may vary by SDK version, so verify these signatures in the SDK headers.